No reply text from Claude appears when a developer prints what comes back from submitting two batched requests. The object returned only describes the job: two requests counted as `processing`, none yet `succeeded`, `errored`, `canceled` or `expired`, and `null` for the end time (`ended_at`), the cancellation time (`cancel_initiated_at`) and the results link (`results_url`). This is normal for the Message Batches API, which works asynchronously. The tallies live in `request_counts`, and the new batch starts with `processing_status` set to `"in_progress"`.